After writing a script that handles a common request in the Model Context Protocol (MCP) project, a contributor announced that things felt faster now. A reviewer asked for numbers, and he had none from before the change. The MCP Infrastructure Working Group, which builds the project's shared infrastructure and automation, sets a measurable standard here. One of its success criteria is that routine requests take less time and require fewer manual steps, and the group measures both before and after automation. Two quantities matter, time taken and manual steps needed, and each is taken at two points. A contributor working to this standard notes how long the request takes and how many hand-done steps it needs while the old process is still in use, then repeats the count once the automation is running.